**The Shut down item in the iOS Simulator pane**

**Shut down** is a menu item in the iOS Simulator pane of Claude Code Desktop (public beta on macOS) that shuts down the attached device right away. Click the device's name at the top of the pane and select the item, which includes the device name, for example **Shut down iPhone 17**. Claude Code Desktop's automatic shutdown covers only the simulators it booted itself. Devices booted outside it, such as in Apple's Simulator app or in Device Hub, aren't shut down automatically.